Deprecated status applies to just one of the version strings associated with the MCP connector, the beta feature that links Claude's Messages API to remote Model Context Protocol (MCP) servers. It is not `mcp-client-2026-11-21`, the beta header named in the feature metadata. Nor is it the string in the basic Python SDK example, which calls `client.beta.messages.create` with `betas=["mcp-client-2025-11-20"]`. The deprecated one is the previous version, `mcp-client-2025-04-04`.